**`options.env` in the TypeScript Agent SDK**

`options.env` sets the environment of the Claude Code process that the TypeScript Agent SDK spawns. Without it, the process inherits the parent environment. Once it is set, it replaces that environment entirely. To keep variables for an LLM gateway (an organization's proxy to the model provider), spread `process.env` into it:

```ts
const result = query({
  prompt: "...",
  options: {
    env: {
      ...process.env,
      ANTHROPIC_BASE_URL: "https://llm-gateway.example.com",
      ANTHROPIC_AUTH_TOKEN: process.env.GATEWAY_KEY,
    },
  },
})
```

The Python Agent SDK differs, merging its `env` on top of the inherited environment.